Thinking summaries on Claude Platform, the text inside thinking blocks that condenses Claude's reasoning before an answer, can be displayed progressively in a stream. An application does not need the complete response in hand before it shows them. Anthropic demonstrates this in "Streaming thinking summaries". The alternative is the `display` value `"omitted"`, under which the API sends no thinking text ahead of a streamed answer. That lets the answer start sooner, although it does not lower the cost.